A novelist keeps her manuscript in Google Docs. Her editor wants a Word file, and a friend wants a copy for an e-reader. Both can come from the Google Drive API v3 endpoint `files.export`, which converts a Google Workspace file into the format named in its required `mimeType` parameter, up to 10 MB.

The google-drive-api skill, part of the google-drive plugin in Anthropic's claude-tag-plugins repository, lists nine allowed targets for a Google Doc:

- `text/plain`
- `text/markdown`
- `text/html`
- `application/zip` (HTML)
- `application/rtf`
- `application/pdf`
- `application/epub+zip`
- `application/vnd.oasis.opendocument.text`
- `application/vnd.openxmlformats-officedocument.wordprocessingml.document` (.docx)

The editor gets the last one, and the friend gets `application/epub+zip`. The Word export looks like this:

```
GET /files/{fileId}/export?mimeType=application/vnd.openxmlformats-officedocument.wordprocessingml.document
```